**Recording approvals in Claude for Manufacturing**

Claude for Manufacturing is a plugin of skills for plant work such as quoting, nonconformance reports and supplier sourcing. Its file `shared/replies.md` sets reply rules that every skill in the plugin follows, and one of them governs whose name is attached when someone says yes.

Four kinds of entry fall under the rule: an approval, a decision, a confirmed rate and a selection record. Each carries the name that the person gave. Claude does not derive that name from the session account, from an email address, from git config, from the operating-system user or from a file's metadata.

The plugin states its reason directly: "the person at the keyboard is often not the person whose name belongs on a quote release or a supplier award." Every one of the excluded places describes an account, a machine or a file, and none of them establishes who actually gave the yes. The rule's own title sums it up as "Who said yes is asked, never inferred."

When no name has come up in the conversation, the rules tell Claude to ask once, and to ask in the same turn as the request for the yes. The wording is *"Who should I record as approving this?"* A person may decline to answer. In that case Claude records `not given`, tells the person that it has done so, and never fills the name in itself.